Ingrid usually lets Claude Code run with as few prompts as possible, and she wonders whether her habit suits the plugin she just installed for planning a hack day. For the Champion Kit plugin, it doesn't. The Champion Kit README says to run it in Manual mode (`default`) or accept-edits mode.

The reason is file reading. In those two modes, Claude Code asks before `repo-scout`, the plugin's read-only helper agent, or any other tool reads a file outside her working directories, such as `~/.ssh`. Auto mode and bypass-permissions mode can skip that prompt, so the README says not to use them with this plugin. Ingrid switches to Manual or accept-edits mode before typing `/champion-kit:hackathon`.